**Q: I'm porting Python code that manages Managed Agents memories to Go, and `Create` and `Retrieve` don't seem to exist. What are these calls named in each SDK?**

Go calls them `New()` and `Get()`. For Claude Managed Agents memory stores (beta), the names for creating, updating and reading a memory differ by language:

| SDK | Prefix | Create / update / read |
|---|---|---|
| Python, Ruby | `client.beta.memory_stores.memories.` | `create()`, `update()`, `retrieve()` |
| TypeScript | `client.beta.memoryStores.memories.` | `create()`, `update()`, `retrieve()` |
| Go | `client.Beta.MemoryStores.Memories.` | `New()`, `Update()`, `Get()` |
| C# | `client.Beta.MemoryStores.Memories.` | `Create()`, `Update()`, `Retrieve()` |
| Java | `client.beta().memoryStores().memories().` | `create()`, `update()`, `retrieve()` |
| PHP | `$client->beta->memoryStores->memories->` | `create()`, `update()`, `retrieve()` |
| Rust | `client.beta().memory_stores().memories().` | `create()`, `update()`, `retrieve()` |

On the command line, run `ant beta:memory-stores:memories create`, `ant beta:memory-stores:memories update` or `ant beta:memory-stores:memories retrieve`.